Repeatedly contacting a lapsed customer who has not answered carries two costs. The brand suffers, and when the channel is email, deliverability gets worse for all other recipients too. To avoid this, a business should make a single good attempt and not follow with a second or third. The one-attempt limit is part of the win-back guidance in churn-signals.md, a reference of the review-reputation skill in Anthropic's Small Business plugin.